Sending a message to a Claude Managed Agents session and only then listening can lose part of the answer, since events from before a stream opened are not delivered on it. The safe order is open, send, read. In this Python SDK example, `client` is an `Anthropic()` instance and `session_id` is the session's ID:

```python
with client.beta.sessions.events.stream(session_id) as stream:
    client.beta.sessions.events.send(
        session_id,
        events=[{"type": "user.message", "content": [{"type": "text", "text": "What did you do?"}]}],
    )
    for event in stream:
        if event.type == "agent.message":
            for block in event.content:
                if block.type == "text":
                    print(block.text, end="")
        elif event.type == "session.status_terminated":
            break
        elif event.type == "session.status_idle" and event.stop_reason.type != "requires_action":
            break
```

So `events.stream` comes before `events.send`.